**Q: Our repo's settings used to switch on Claude in Chrome for everyone who cloned it. After updating Claude Code, nothing happens. Did we break the config?**

Your config is probably fine, because the rule itself changed. In Claude Code 2.1.290, released on October 5, 2026, a project's settings files lost the ability to turn on Claude in Chrome. Each person now enables it in one of three ways:

- start Claude Code with the `--chrome` flag
- run the `/chrome` command
- turn it on in their own user settings

For example:

```
claude --chrome
```

Tell teammates to use one of these routes rather than relying on the project's settings files.